`api.anthropic.com` is the host to use when a script requests a download URL for the offline installer of Claude Desktop on third-party (3P). Replace `claude.ai` in the URL with it, because `claude.ai` can answer a script's request with HTTP 403. For Windows x64, `https://claude.ai/api/desktop/win32/x64/offline/latest/redirect` becomes:

```
https://api.anthropic.com/api/desktop/win32/x64/offline/latest/redirect
```